`agent_field_not_overridable` is a 400 error from Claude Managed Agents for an `agent_with_overrides` selector that carries a key it may not override. The gate for the selector is open in this case. Only `model`, `system`, `tools`, `mcp_servers` and `skills` can be overridden. In the road trip planner quickstart (anthropics/claude-quickstarts), the error appears only if someone edited the `sessions.create` call in `src/app/api/session/route.ts`, and removing the extra key fixes it.